**Q: There's only one skill in my repo, so I dropped the file at `.claude/skills/SKILL.md`. The Managed Agents session acts like it isn't there. Why?**

The file has no skill directory around it. Claude Managed Agents (beta) discovers repository skills at session start only at `.claude/skills/<skill-name>/SKILL.md` from the repository root, even when there is a single skill. These three placements all go undiscovered:

- `.claude/skills/SKILL.md` lacks a named skill folder.
- `.claude/skills/tools/code-review/SKILL.md` is nested more than one directory level deep.
- `skills/code-review/SKILL.md` uses a `skills` directory that is outside `.claude`.

Move your file into a named folder, such as `.claude/skills/code-review/SKILL.md`, then start a new session, because the scan runs only once, at session start.